**Which key can read a compliance review notice?**

Before requesting `GET /v1/compliance/review/notices/{notice_id}` from the Claude API, look at two things about your credential: the kind of key and the scope it holds. This beta Compliance endpoint, called Get Review Notice, returns a single message that Anthropic sent to an organization, such as a warning or a question. The credential that can make the call is an Admin API key, and the scope on it is `read:compliance_review_cases`.